**The prefix-break baseline**

The prefix-break baseline is the yardstick for a preserved-thinking migration on the Claude API. On models with preserved thinking, such as Claude Fable 5.2 or Claude Opus 5.5, a prefix break happens when an application alters `system`, `tools` or earlier messages, so that replayed `thinking` blocks no longer match their `signature`. The baseline consists of the share of conversations containing at least one break, plus the turn at which each of those conversations first breaks. Both figures come from probing the same test slice, and both are written down before any fix is applied.